**Q: I'm streaming Claude's reply in Python and want to speak it with ElevenLabs one sentence at a time. How do I avoid sending half-finished sentences?**

Use the buffering pattern from the Claude Cookbook notebook "Low latency voice assistant with ElevenLabs" (published November 24, 2025). Add each streamed text piece to a buffer. When the buffer contains `.`, `!` or `?`, split it on that punctuation. Every element except the last is a complete sentence and goes to ElevenLabs text-to-speech. The last element is kept as the new buffer for the next round.

```python
import re

sentence_pattern = re.compile(r"[.!?]+")
sentence_buffer = ""

with anthropic_client.messages.stream(
    model="claude-haiku-5-5",
    max_tokens=1000,
    output_config={"effort": "low"},
    messages=[{"role": "user", "content": transcription.text}],
) as stream:
    for text in stream.text_stream:
        sentence_buffer += text
        if sentence_pattern.search(sentence_buffer):
            sentences = sentence_pattern.split(sentence_buffer)
            for i in range(len(sentences) - 1):
                complete_sentence = sentences[i].strip()
                if complete_sentence:
                    ...  # send complete_sentence to text-to-speech
            sentence_buffer = sentences[-1]
```

One caveat: sentences synthesized independently sound disconnected.